**Since our Idira SWA token now stays in memory and never hits a file, there's nothing left for another process to misuse against the Claude API, correct?**

No, the agent socket still needs protecting. With a token provider, your code fetches the JWT-SVID (the short-lived token carrying the workload's SPIFFE ID) from the Secure Workload Access (SWA) Agent over a socket. Workload Identity Federation exchanges that token for an Anthropic access token, so any process capable of fetching your workload's JWT-SVID can call the Claude API as your workload.

Limit which processes can reach the socket. It sits at `unix:///tmp/swa-agent/public/api.sock` in Kubernetes and at `unix:///run/swa-agent/api.sock` on VMs and bare metal. The file-based spiffe-helper setup has a matching risk: there, the token file should be readable only by your workload.